**`DELETE /crm/v3/objects/{type}/{id}` and `gdpr-delete`**

`DELETE /crm/v3/objects/{type}/{id}` does not erase a HubSpot CRM record. It archives the record as a soft delete, which stays in the recycle bin for about 90 days. `POST /crm/v3/objects/{type}/gdpr-delete` is different: it performs a permanent GDPR delete that is irreversible. Its body is either `{objectId}` or `{idProperty, objectId}`. The hubspot-api skill reference in Anthropic's claude-tag-plugins repository lists both calls.

```
DELETE /crm/v3/objects/{type}/{id}
POST   /crm/v3/objects/{type}/gdpr-delete    {objectId} or {idProperty, objectId}
```